**The `ce-plugins-2026-09-01` beta and `400` errors**

`ce-plugins-2026-09-01` is a beta whose absence brings additional `400` conditions into play in the Claude Enterprise Plugins API. A request that does not send this beta returns `400` if its `anthropic-version` header is missing or invalid. Such a request also returns `400` if it sends a beta that the API does not recognize, a beta that your organization does not have access to, or two betas that conflict.